An agent in Claude Managed Agents that should research only a fixed group of sites is given a list of up to 64 ASCII domains, with no path on any domain meant for page fetching. That list belongs on the agent toolset, specifically on its `web_search` and `web_fetch` entries, under `allowed_domains`. To exclude sites rather than permit them, the same entries accept `blocked_domains` under identical limits. Using either field here is Beta and needs the header `managed-agents-2026-04-01`.